An MCP server inside a private network can be made reachable from Claude without opening an inbound port, exposing the server publicly or allowlisting IP addresses on the origin. This works because an Anthropic MCP tunnel carries its traffic over a connection that only goes outbound. Anthropic's plugin for setting up such a tunnel is mcp-tunnels, found in the anthropics/claude-plugins-official repository.